**We've sorted our Claude Enterprise roles into light, standard and power tiers. Where do the actual numbers come from?**

Take each tier's number from your own usage history, or from your account team's sizing guidance if you have an account team. Record the date you set it. Treat the figure as an opening number that you adjust against your own usage, not as a target.

Two things bound where you can land. One is the organization ceiling, the monthly total held by your budget owner, which no group cap can exceed in effect. The other is the set of surfaces each group actually gets, since Claude Code and Cowork consume more per session than chat.